**Q: I just installed the Claude for Manufacturing plugin and onboarding wants me to upload a pile of documents before it asks many questions. What's the point of that?**

That is Step 2 of the `onboarding` skill, called bulk document intake, in the Claude for Manufacturing plugin from the anthropics/claude-plugins-official repository. The skill's reasoning is that a plant almost always has the answers to half the setup interview already, sitting in documents nobody thought to hand over. So Step 2 asks for those documents up front and reads them. The interview that follows then becomes "confirm or correct": Claude shows you what it found in a file, such as shift start times, and you accept or fix it instead of typing it from scratch.